A developer at a furniture retailer joins logged sign-off events to current security results on `organization_id` and gets zero rows. A string comparison of timestamps is also part of the join.

Matching a Compliance API Security posture endpoint response to a stored Activity Feed attestation activity uses differently named fields:

- The response's `organization_id` equals the activity's `organization_uuid`. The activity's own `organization_id` has the `org_` prefix, which explains the empty join.
- The response's `controls[].id` equals the activity's `control`. One exception applies: an activity naming `mdm_cowork_required_organization` counts for `mdm_chat_required_organization`.
- Where the response shows the attestation, `attestation.attested_at` equals the `created_at` of the newest activity whose action is `attested`, `changed`, or `renewed`.

The two timestamps must be compared as times, not strings, so the developer should parse both before testing equality.